A product manager at a gift retailer, Gareth, doubts that a chatty sentence can work as a search. He asks his engineers for a worked example before approving a prototype.

They point to the Claude Cookbook recipe "Retrieval-augmented generation using Pinecone" (February 18, 2024). It embedded one sentence with Voyage AI's voyage-2 model and searched a Pinecone index of Amazon product descriptions with `top_k=5`. The sentence was: "I want to get my daughter more interested in science. What kind of gifts should I get her?"

Five matches came back, highest score first, ranging from about 0.773 down to 0.765:

1. Scientific Explorer My First Science Kids Science Experiment Kit
2. Super Science Magnet Kit
3. BRIGHT Atom Model - Student
4. Thames & Kosmos Biology Genetics and DNA
5. Educational Insights Nancy B's Science Club Binoculars and Wildlife Activity Journal

Most were science kits. The recipe calls these results good but open to further optimization.